Carpenters using a lumber-estimating tool want two panels on screen: the working that Claude did, and the final quantity. The Ruby code behind it must therefore tell reasoning apart from answer.

The Anthropic Ruby SDK returns them as separate blocks in `message.content`. The request asks for adaptive thinking with `thinking: { type: "adaptive" }`, and a `case` on `block.type` routes each block:

```ruby
message = client.messages.create(
  model: :"claude-opus-5-6",
  max_tokens: 16000,
  thinking: { type: "adaptive" },
  messages: [{ role: "user", content: "How many 2.4 m boards are needed for 58 m of fence rail?" }]
)

message.content.each do |block|
  case block.type
  when :thinking then puts "Thinking: #{block.thinking}"
  when :text then puts "Response: #{block.text}"
  end
end
```

A `:thinking` block is read with `block.thinking` and a `:text` block with `block.text`. The types are Symbols, and calling `.text` on a non-text block raises NoMethodError. On Claude Opus 5.6, omitting `thinking` is equivalent to the adaptive setting.